`invalid_client` is a sign-in error that Claude Desktop on third-party inference writes to `main.log` on the user's device when connecting to a Google MCP server. It has two possible causes. Either the value in **Client secret** doesn't belong to the OAuth client named in **Client ID**, or that secret was deleted in Google Cloud. Both fields are part of the server's managed entry.